# Code review: two prompts for the Claude API

**Prompt 1, feedback analysis, as submitted:**

```text
Analyze this feedback and give me JSON.
```

**Reviewer:** This leaves every field up to Claude. Consistent output comes from defining the format precisely, whether that is JSON, XML or a custom template, so that Claude follows all the elements we need. Spell out the keys, each with its allowed values or type:

```text
Analyze this feedback and output in JSON format with keys: "sentiment" (positive/negative/neutral), "key_issues" (list), and "action_items" (list of dicts with "team" and "task").
```

I'd keep this as a prompt only if we want more room than a schema gives. Otherwise structured outputs, the Claude Platform feature for schema-following JSON, is the tool to reach for.

**Prompt 2, sales report, as submitted:**

```text
Write today's sales report as XML.
```

**Reviewer:** Same weakness here. Put a complete template in the `User` turn: a `<report>` holding `<summary>`, `<top_products>`, `<regional_performance>` and `<action_items>`, with placeholder values inside. If our model accepts prefilling, meaning we write the start of the `Assistant` turn ourselves, we can add the template's opening as the prefill:

```xml
<report>
    <summary>
        <metric name=
```

Confirm the model first, because Claude 4.6 and later models and Claude Mythos Preview don't support prefilling.

**Author:** Are there other prompt-level options?

**Reviewer:** Exact formats and prefilling are two of the four consistency techniques. Constraining with examples and grounding answers in retrieval are the other two.